Linking a Slack workspace to a Claude organization for Claude Tag depends on the sender's role in Slack. If Claude answers "Only Slack workspace admins (or Enterprise Grid org admins) can link this workspace to a Claude organization…", the person who asked for the pairing code holds neither of those roles. A workspace admin or Grid org admin has to be the one who sends `@Claude connect`.